**Q: With Resumable Messages, my second resume of a long turn came back without a token. I logged the previous resume request. Can I roll back to it?**

Yes, that is the retry option in Resumable Messages (beta, Claude Platform). Take the earlier resuming request, which is the request that carried a resumption token, and send it again with that same token and the same blocks. Throw away the responses that came after it, since you are redoing the turn from that point.

Two limits apply. The retry works only while the earlier token is still valid, so once it expires you must start again or ask Claude to continue. Server tools can also run a second time during the retry.